A meeting-notes product is ready to launch on a workspace that was just pointed at the company's Amazon S3 bucket. The save succeeded, and the release manager asks whether real customer traffic can start.

With customer-owned storage in Enterprise Frontier Safeguards (EFS, in beta), the switch doesn't take effect right away, and the evidence is in the bucket itself. Confirm it in this order:

1. Send only test requests with no sensitive data.
2. Watch for new objects under `slab/` or `safeguards-data/slab/`.
3. Once they arrive, wait 10 more minutes, still sending only test requests.

The extra 10 minutes matter because Anthropic's servers don't all pick up the change at once. Until that wait ends, the workspace's Sealed Safety Data might go to Anthropic-managed storage. This check assumes that no other workspace already sends data to the bucket. If one does, ask your Anthropic account team before sending real traffic.